A first-time workshop leader, a third-grade teacher, has been rehearsing with the slides on her laptop and a stack of handwritten index cards beside it. She keeps losing track of which card belongs to which slide.

If she is presenting the deck from the Claude Academy course "AI Fluency for pK-12: Train the Trainer," she can turn on speaker notes and set the cards aside. In the lesson "Deck and facilitator guide," toggling the notes on displays the facilitator guide right below the slide as she presents. The facilitator guide contains the key points and the activity setup for each slide, so what she needs to say and arrange appears underneath the slide she is showing.